**Five mistaken beliefs about Claude API requests and responses**

**"Every endpoint has the same size ceiling."** On the first-party Claude API the ceiling depends on the endpoint. The Files API has the highest, 500 MB, and the Message Batches API stops at 256 MB. Going over either returns a 413 `request_too_large` error.

**"First-party limits apply wherever Claude runs."** Partner-operated platforms choose their own. Amazon Bedrock allows 20 MB per request, and Claude Models on Google Cloud (Google managed) allows 30 MB. A 25 MB request therefore fits the Google managed limit and exceeds Bedrock's. Confirm the current numbers in each platform's documentation.

**"A response has exactly one request ID."** Claude Platform on AWS, the Anthropic-operated AWS offering, sends two. It adds the AWS header `x-amzn-requestid` next to the standard `request-id`.

**"The workspace header shows up only for non-default workspaces."** The Claude API returns `anthropic-workspace-id` even when the credential resolves to the organization's default workspace. Its value looks like `wrkspc_01AbCdEfGhJkLmNpQrStUvWx`. A companion header, `anthropic-organization-id`, reports which organization the credential belongs to.

**"A pagination cursor is a position that works in either sort direction."** The `page` query parameter on list endpoints takes an opaque cursor copied from an earlier response. Where an endpoint supports sorting through `order` (`asc` or `desc`), the cursor is tied to the direction in effect when it was created. A cursor obtained under `asc` is not valid with `desc`.